**Troubleshooting: an eval score for a Claude model that you can't trust**

**Symptom.** A Claude model scores well on your eval, the graded test of inputs and expected answers, but the number doesn't seem to describe how the prompt does on production inputs. Check these four things against the guidance in Claude Academy's Introduction to Evals course.

**The cases came from sample data.** Sample data shows only how a model does on samples. Rebuild the cases from your own real inputs so that they are specific to your task. The mix of cases matters most, and it should resemble what production sends you.

**Unusual inputs are missing or overrepresented.** Edge cases are unusual inputs that production still sends, and a scanned report is one example. Stratify them by giving each kind roughly its production share. Scanned reports that make up 5% of arrivals should be about 5% of the cases.

**The expected answers were written after the models ran.** The code grader compares model answers against the labeled set, which is the set of cases whose expected answers a person wrote down. Write each expected answer yourself, working from the input, before any model runs.

**The LLM judge was never checked.** An LLM judge is a second model that decides whether an answer is right. It suits fields where two different sentences can both be correct, and it is quick, flexible, and scalable. Those qualities don't remove the need to verify it. Hand-grade a sample of answers before trusting the judge with the rest, as a teacher grades a few essays before relying on an assistant.